After a merger, an advisory team has two client databases running side by side. A partner starting work on a new lead worries that notes will land in the wrong one.

When tools come back for more than one CRM, the prospect-intake skill in Anthropic's Claude for Financial Advisors plugin follows its "Ask-Once, Then Route Convention" in fixed order. Claude searches one CRM for the prospect, asks the advisor once which CRM is the book of record, then searches and writes to only that one. The question comes as soon as the first search returns, whether it produced a match, several candidates, nothing or an error. The second CRM is never searched before the advisor answers, since a new prospect often isn't in either. The skill's sample wording: "I didn't find [prospect] in Wealthbox — is Redtail where you keep prospects, or should this go into Wealthbox as a new contact?"